Every question to a veterinary clinic's scheduling assistant triggers a dozen calendar lookups, one for each vet and room. The model is consulted again after every lookup, so replies are slow, and raw appointment lists pile up in the conversation.

Programmatic tool calling on Claude Platform fits this pattern. Claude writes code that calls the clinic's own lookup tool from inside a code execution container, so individual calls no longer need a round trip through the model. Latency drops in multi-tool workflows, and token use falls because the code can filter or process the calendars before anything reaches the context window.

The developer includes the code execution tool at version `code_execution_20260120` or later, adds `allowed_callers: ["code_execution_20260120"]` to the lookup tool, and uses a supported model such as `claude-opus-5-6`. Claude Haiku 4.5 does not support the feature.